Twenty-five dollars is 2,500 cents, and cents are what a Claude Managed Agents session budget counts (beta `managed-agents-2026-04-01`). A session budget is a hard, list-priced, USD-only cap on what one session may spend. To express $25.00, write the whole number of cents and put it in quotes, since the value travels as an integer string:

```json
"budget": {
  "type": "limit",
  "max_list_cost": { "amount": "2500", "currency": "USD" }
}
```

By the same arithmetic `"500"` means $5 and `"4000"` means $40.00. The field that takes this number is `max_list_cost.amount`.